A retried request in the Anthropic Go SDK is not sent again right away, for example after a 429 Too Many Requests response to `client.Messages.New()`. The delay has two possible origins. The fallback is a short exponential backoff that the SDK applies on its own. When the response states a waiting time, the SDK waits for that long instead, and the header that states it is `retry-after`.